**A different path, and terms to accept again**

"We signed Anthropic's zero data retention paperwork already, so I assumed we were done," says the founder of a podcast-editing service. She is also puzzled that she has no eligibility list to match her studio customers against. Anthropic has told her that those customers apply to it directly.

For Enterprise Frontier Safeguards (EFS) on Claude Platform, direct application has its own flow. It replaces three standard steps: checking eligibility, creating and marking the user profile as eligible, and waiting for Anthropic's approval of that mark. The service needs neither the eligibility list nor the matching script.

The paperwork is not finished, though. When setting up its organization, the service has to accept the EFS terms, and its earlier acceptance of the zero data retention (ZDR) terms doesn't cover that. Each studio is served as a customer without EFS until the last step of the flow.